**Q: Risk detection emails aren't going out from our self-hosted Managed Agents server. The log sometimes says `i/o timeout` and once said `connection refused`. I can reach the mail server fine from my laptop, so what should I check?**

Start with `mail.host` and `mail.port`. For mail on a self-hosted Claude Managed Agents server, messages containing `i/o timeout`, `connection refused`, or `lookup` all lead to the same two checks. First, confirm that both settings hold the right values. Second, confirm that the Managed Agents server can reach that host and port directly.

A working connection from your laptop doesn't settle the second check, because the route that matters starts at the server. After the fix, restart the server. The `check-mail` command also shows these mail messages.